**Pairing conversation: a Go developer sets up `ant` in zsh**

Priya and Tomás sat down to get `ant`, the command-line tool for the Claude API, running on Tomás's machine.

**Tomás:** I already have a Go toolchain. Can I build the CLI from source?

**Priya:** You can, provided that your Go is version 1.26.11 or later. This is the command:

```bash
go install github.com/anthropics/anthropic-cli/v2/cmd/ant@latest
```

**Tomás:** It finished. Where did the binary go?

**Priya:** `go install` puts it in `$(go env GOPATH)/bin`. If that directory is missing from your `PATH`, add it:

```bash
export PATH="$PATH:$(go env GOPATH)/bin"
```

**Tomás:** Done. How does it get permission to call the API?

**Priya:** Type `ant auth login`. Your browser takes you through OAuth with the Claude Console, and the credentials are stored locally. The CLI uses those stored credentials for its API calls.

**Tomás:** I'm signed in. Give me something to try.

**Priya:** Send a greeting to `claude-opus-5-6` through the Messages API, with `--max-tokens` set to 1024:

```bash
ant messages create \
  --model claude-opus-5-6 \
  --max-tokens 1024 \
  --message '{role: user, content: "Hello, Claude"}'
```

**Tomás:** That returned a message. I use zsh, so I'd like shell completion too.

**Priya:** The CLI generates the completion script itself. Write it to a file named `_ant` in the first directory of your `fpath`:

```bash
ant @completion zsh > "${fpath[1]}/_ant"
```

**Tomás:** Is that everything?

**Priya:** One step remains. Either restart the shell or run `autoload -U compinit && compinit` in the one you have open.